**Q: I need Claude to hand me back clean JSON for summaries and entity lists. Is there a worked example of a reliable way to do this?**

Yes. The Claude Cookbook recipe "Extracting structured JSON using Claude and tool use," by Alex Albert and published April 3, 2024, covers this case. The technique is to define a custom tool and use its `input_schema` to describe the JSON shape you want: the field names, their types and what each one means. When Claude calls that tool, the arguments it supplies follow your shape, and those arguments are your data. The recipe is written in Python with the `anthropic` library and applies the same pattern to several tasks, including article summarization (`print_summary`), named entity extraction (`print_entities`) and sentiment analysis (`print_sentiment_scores`).